Log searches serve to confirm a hypothesis, not to fish for one, in the incident procedure of Anthropic's "Ship Your First Managed Agent" workshop. The hypothesis comes from the code: if a deploy matches the moment the paged service's latency or error rate moved, the agent first reads that deploy's diff and looks for the team's known failure patterns, such as a new query with no index. Grepping the log follows as verification. These are steps 3 and 4 of the `incident-triage-runbook` skill in the anthropics/cwc-workshops GitHub repository.